**Q: Does web search in the TypeScript Agent SDK take any domain filters, or is it just a query string?**

It takes filters as well. The `WebSearch` tool searches the web and returns formatted results. Its input type, `WebSearchInput`, has one required field, the string `query`, plus two optional arrays of strings named `allowed_domains` and `blocked_domains`.

```typescript
type WebSearchInput = {
  query: string;
  allowed_domains?: string[];
  blocked_domains?: string[];
};
```

A call containing only `query` matches the type. When you already have a specific URL, the separate `WebFetch` tool fetches its content and processes it with an AI model.